**Custom tools: who does what**

A custom tool on Claude Platform divides the work between two parties. Claude's part is the request: it asks to call the tool. The developer's part is execution: their own code runs the tool and returns the result. With an inventory lookup defined as a custom tool, for example, Claude asks for the lookup, and the developer's application performs it and hands back the stock count.